Priya administers Claude Tag for a design agency, and the channel `#brand-refresh` needs Claude to work with one more repository. Until now she has created a whole new bundle, a grouped set of access items, every time a channel needed a single thing.

Claude Tag can give a place one item directly. A place is one of three scopes: the **Slack** page (every connected workspace and channel), a workspace, or a single channel. Priya goes to `claude.ai/admin-settings/claude-tag`, opens the **Channels** tab under **Claude's access**, and opens the page for `#brand-refresh`. There she selects **Add** under **Claude's access** and chooses **Repository**; the other item choices are **Connector**, **Plugin** and **Skill**. The dialog opens on the tab for the kind she picked. If she also wants a skill, the dialog's **Connectors**, **Plugins**, **Skills** and **Repositories** tabs switch between kinds.